**Q: Just checking before I hand over my brief: canva-creator won't push a post live on the spot, will it?**

It won't. "No publishing" is one of the approval gates in the canva-creator skill of Anthropic's small-business plugin. Every HubSpot social post is staged with `status` set to `SCHEDULED`, never `PUBLISHED`, so the owner controls go-live.

Scheduled posts do still go out at their scheduled times. The skill's final message says so directly: "They'll go out as scheduled — you can cancel or edit any post in HubSpot." If a post needs to be changed or pulled, you do that in HubSpot.